**I assumed every linked customer comes with an access token, but an older one has none. Did we lose it?**

Check which scope that customer approved. In Linked billing, part of the Claude Platform OAuth beta, a customer who approved only the deprecated scope has no OAuth access token of their own, so nothing went missing from your store.

The per-customer access token is the credential that can bill only that one customer, useful when code you don't fully control calls Claude for them, such as an agent's sandbox. That setup isn't available for a customer with only the deprecated scope, since no such token exists. The per-customer setup with refreshes expects **Offline access** to be on for your app and the customer to have approved `billing:attribution offline_access`.